# Case Study: Transcribing a Botanist's Field Notebooks with Claude Fable 5.1

A university herbarium photographed a set of handwritten notebooks and planned to transcribe them, using a 300,000-word typed species catalog as reference material. Four properties of Claude Fable 5.1 shaped the project.

**Photographs could go in, and only text could come out.** Claude Fable 5.1 accepts images alongside text, which suited the notebook photos. A curator also hoped for redrawn leaf sketches, but the model's output is limited to text, so the team asked for written descriptions.

**The catalog took more than half of the context window.** The window holds 1M tokens. On the current tokenizer, introduced with Claude Opus 4.7, that equals about 555k words or 2.5M Unicode characters, which put the catalog near 540k tokens. The figure of about 750k words per 1M tokens applies to earlier models and would have suggested only 400k. A 200k-token window, roughly 150k words, could not have held the catalog at all.

**Transcripts had to be produced in parts.** On the synchronous Messages API, Claude Fable 5.1 returns at most 128K tokens. The team looked at the `output-300k-2026-03-24` beta header, which permits up to 300k output tokens on the Message Batches API. It is supported on Claude Opus 4.6, 4.7, 4.8, 5 and 5.5, Claude Sonnet 4.6, 5 and 5.5, and Claude Haiku 5.5. Claude Fable 5.1 is not among them, and neither are Fable 5.2, Opus 5.6 or Sonnet 5.6.

**Recent name changes were pasted into the prompt.** June 2026 is both the training data cutoff of Claude Fable 5.1 and its reliable knowledge cutoff, the date through which its knowledge is most extensive and reliable. The team therefore supplied later taxonomy revisions as text.